The manifest `.claude-plugin/plugin.json` must be among the files uploaded with Create Plugin Version (`POST /v1/organizations/plugins/{plugin_id}/versions`), the Claude Plugins API endpoint that adds a version to an organization-owned Plugin. The `name` in that uploaded manifest must equal the `name` of the existing Plugin. The Plugins API is for Claude Enterprise organizations only and is not available to Claude Console organizations or organizations with HIPAA readiness enabled.